# Case study: an organization with Enterprise Frontier Safeguards takes on a PHI workload

A company set up Enterprise Frontier Safeguards (EFS), one of Anthropic's data handling arrangements for the Claude API (EFS ZDR is in beta). To get EFS for its organization, the company confirmed that the organization doesn't process protected health information (PHI), and Anthropic added a record of that confirmation. Later, a new product needed to send PHI to the Claude API.

**First idea: reuse a workspace that has EFS.** The team dropped this plan. EFS is not a HIPAA-eligible service, Anthropic's Business Associate Agreement (BAA) does not cover it, and PHI must not be sent to a workspace that uses it.

**Second idea: enable HIPAA readiness on the same organization.** An admin looked for the **HIPAA compliance** card in the Claude Console and found nothing, because the Console hides the card once a company has made the no-PHI confirmation. Requesting a negotiated BAA would not have helped. While the record exists, an organization can't turn on HIPAA readiness through either path.

**What the team did.** It placed the PHI workload in a separate organization. This matches how HIPAA readiness works in general: it is enforced per organization, so HIPAA-ready access and general-purpose access each need their own.

**Contacts for the new organization.** The admin noted two other outcomes that have different fixes. A visible card with a disabled **Enable** button calls for Anthropic support or the account team. A card that is missing for some reason other than the no-PHI confirmation calls for the Anthropic sales team, in which case Anthropic executes the BAA and enables HIPAA readiness for the organization.